Farah leads quality assurance at a logistics startup. A developer's Claude Code shortcut is well formed and runs correctly on ordinary input, and she asks what else should be confirmed before it goes out to the whole team.

The pre-release checklist for slash commands in the plugin-dev plugin's command-development skill (anthropics/claude-plugins-official) has four categories beyond Structure and Functionality.

Edge Cases checks that missing arguments are handled, invalid arguments are detected, non-existent files are handled, special characters work and long inputs are handled. Integration checks that the command works with other commands, with hooks and with MCP where those two apply, and that state management works across invocations. Quality asks for acceptable performance, no security issues, helpful error messages, well-formatted output and complete documentation. Distribution asks that others have tested the command, their feedback has been incorporated, the README is updated and examples are provided.